**Is there a template for telling a clinic client "we filed your paperwork" in the legal-clinic plugin?**

Yes. The client-letter skill in the legal-clinic plugin, part of Anthropic's claude-for-legal repository on GitHub, includes a template called "Brief status update." It is meant for routine notes of the "we filed it" or "we're waiting" kind, such as telling a client that the clinic filed an answer with the court or sent a demand letter to the landlord. The skill's argument hint lists `update` alongside `appointment` and `doc-request`. Keep the template to short, routine news. When a client needs a fuller account of where the case stands, the skill points you to `/status client` instead.